**Comparison: strict and tolerant handling of Claude API responses in Java**

Suppose the Claude API returns a property whose JSON type differs from the type that the Anthropic Java SDK expects. A program can reject such a response early, or it can accept it and decode the value by hand.

With no configuration, the SDK defers the problem: it raises `AnthropicInvalidDataException` only at the moment the property is directly accessed. Response validation moves the check to the front, and it comes in three scopes.

| Scope | Where it is set |
|---|---|
| One returned object | `validate()` chained onto the result |
| One request | `RequestOptions` as the second argument |
| All method calls | `responseValidation(true)` on the client builder |

In this code, `params` is a `MessageCreateParams` and `RequestOptions` comes from `com.anthropic.core`:

```java
// One returned object
Message first = client.messages().create(params).validate();

// One request
Message second = client
    .messages()
    .create(params, RequestOptions.builder()
        .responseValidation(true)
        .build());

// Default for all method calls
AnthropicClient strictClient = AnthropicOkHttpClient.builder()
    .fromEnv()
    .responseValidation(true)
    .build();
```

The tolerant route works on the raw value. An underscore-prefixed accessor returns a `JsonField`, and when the value isn't the documented type, `asUnknown()` combined with `convert(...)` attempts to deserialize it into a class that the application defines, called `MyClass` here:

```java
JsonField<String> id = client.messages().create(params)._id();
Optional<MyClass> myObject = id.asUnknown().map(value -> value.convert(MyClass.class));
```

Validation fits code that wants to learn about a mismatch before using any field. The `JsonField` route fits code that knows an alternative shape for a property and wants to read it.